One run needs a different system prompt than the saved agent has: in Claude Managed Agents (beta), that case is handled by overriding the agent configuration for the single session. Adding `system`, `model` or `tools` as top-level arguments of `sessions.create()` is the wrong fix. Those three fields are defined on the agent, next to `mcp_servers` and `skills`, and the call that sets them is `agents.create()`.